A freelance developer notices that his unattended agent runs keep spending money on checks he never wanted, and he is estimating how long a control layer would take to build. Michael Carpenter, a Twilio product director who built the Feature Factory development system with Claude Code, would look at the prompt first. His view is that when the AI isn't doing what you want, the answer is almost always "communicate better," not "build more." He gave two examples from the project. Headless sessions, which run with no human in the loop, were wasting money on infrastructure validation, and a different prompt fixed it. Chaos validation needed scope gating, and one sentence in the architect subagent's prompt supplied it. Following Carpenter's reasoning, the developer should check what his prompt says about those checks and rewrite it before writing any new code.